**What EFS access does and doesn't do**

Getting access to Enterprise Frontier Safeguards (EFS, beta) is a step taken for an organization on Claude Platform on AWS. It turns on the Compliance API for that organization. It does not enable EFS in any workspace, which remains a separate step. You can't undo access by yourself. To have it removed, contact your Anthropic account team.